**Must Claude call `wait` before I can deliver a finished background result?** *I only check my futures when a wait call shows up.*

It doesn't have to. Anthropic's Python tutorial for async tools on the Claude Messages API looks for finished background calls on every response that contains tool calls. When the response isn't purely `wait` calls, the hold limit is 0, so the check doesn't pause, but it still collects whatever is done:

```python
late_results = take_finished(limit)
# ... build first_results for this response's calls ...
add_results([*first_results, *late_results])
```

`take_finished` waits up to `limit` seconds and returns final results, and `add_results` stores results in the history. Suppose Claude calls `list_packages` just after the tests completed. One `user` message then carries the package list first and the late test summary after it.